**Q: Do I have to say "create a hook" word for word before the plugin-dev hook-development skill applies?**

A: No. That phrase is only one of several triggers in the description of the hook-development skill, part of the plugin-dev toolkit for Claude Code. The skill is also meant to be used when a user asks to "add a PreToolUse/PostToolUse/Stop hook", "validate tool use", "implement prompt-based hooks", "use ${CLAUDE_PLUGIN_ROOT}", "set up event-driven automation" or "block dangerous commands". Mentioning a hook event counts as well. The events that the description names are PreToolUse, PostToolUse, Stop, SubagentStop, SessionStart, SessionEnd, UserPromptSubmit, PreCompact and Notification. A request to block dangerous commands therefore matches even when the word "hook" never appears in it.